**Should I buffer the whole reply before showing it, in case another model steps in?**

*My web app renders Claude API text token by token. I just enabled server-side fallback and I'm worried I'll have to retract words.*

Buffering isn't needed for the handover itself. Server-side fallback (beta, header `server-side-fallback-2026-07-01`) retries a refused request on another model within the same call. When that switch comes partway through a stream, the fallback model continues from the text that already streamed, so what the user has read stays where it is.

One ending does call for removal. If the stream's stop reason, carried on the `message_delta` event, is `refusal`, then no model answered, and the text you displayed should be discarded. Give your UI a way to clear the message for that case.